**Q: I already went through setup for another claude-for-legal plugin. I assume ip-legal will make me describe my company all over again?**

It shouldn't. The cold-start-interview skill, which runs setup for the ip-legal plugin in the GitHub repository anthropics/claude-for-legal, tells Claude to look for a shared company profile at:

```
~/.claude/plugins/config/claude-for-legal/company-profile.md
```

If that file exists, Claude is to read it and show a one-line confirmation of your name, practice setting, company, industry and jurisdictions. You can say "update" to change the shared profile. If you confirm the line is right, Claude skips the company questions and goes straight to the questions that are specific to ip-legal.